Five effects can make a Claude application faster: making fewer calls, shortening time to first token (TTFT), writing fewer output tokens, producing output faster, and spending less time outside the model. Any new Claude Platform feature, model or setting that could bring one of them is worth testing, and it is adopted only after an eval, like any other change. Such latency candidates turn up in the features overview and in release notes dated since the current model came out.